An operations lead at a grocery chain asks an analytics agent about a measure nobody has formally defined yet. She needs it to pick a trustworthy table instead of guessing.

Anthropic's analytics stack covers this case with lineage and the transformation graph, as its data team explained in the June 3, 2026 article "How Anthropic enables self-service data analytics with Claude." When the semantic layer of defined metrics doesn't cover a question, lineage and table ranking, based on number of references, let the agent reason about which upstream models feed a concept, which are deprecated and which share grain. The team describes the shift as going from "I don't know the metric" to "I know which governed model to aggregate from." Lineage is also the backbone of the freshness and provenance signals surfaced in the team's online validation.